**Q: During the legal-clinic setup interview, what happens if I give a wrong statute number or deadline from memory?**

The `cold-start-interview` skill in Anthropic's `legal-clinic` plugin (GitHub repository anthropics/claude-for-legal) instructs Claude to check such statements before saving them. This covers a specific rule citation, statute number, case name, deadline, threshold, jurisdiction or registration number, provided it is something Claude can sanity-check. The check comes before the value is written into the clinic's configuration. When your answer conflicts with Claude's understanding, or with a document you pasted, Claude is told to raise the conflict and ask you to choose. The skill's model wording is: "You said the threshold is X; my understanding is Y — can you confirm which goes in the profile? `[premise flagged — verify]`"